An engineer building an internal dashboard runs Claude Code non-interactively and wants results to appear while the run is underway. She also wants to tell which messages come from sub-tasks that Claude started.

Print mode, invoked with `-p`, covers both needs across two releases. Claude Code 0.2.66 added streaming output to print mode through an output format flag:

```bash
claude -p --output-format=stream-json
```

Later, version 1.0.17 made `-p` mode emit messages from sub-tasks. Those messages can be identified by the `parent_tool_use_id` property, so her dashboard checks for that property to separate sub-task messages from the rest. She needs at least 0.2.66 for streaming and at least 1.0.17 to see sub-task messages in the output.